**PowerShell as a login shell on a Linux host in Claude Desktop SSH sessions**

A host can run Linux and still be turned away by Claude Desktop when a user starts an SSH remote session from a device with `sshHostProgramsPreinstalled` on. In that case, switch the login shell of the SSH user away from PowerShell to a different shell. Otherwise, point the user to a Linux host on which the organization has preinstalled Claude's programs. Both remedies answer the same card, whose text is `Your organization allows SSH sessions only on Linux hosts it has set up for Claude.`